**`listen.public_url` and forwarded headers in Claude apps gateway**

`listen.public_url` is the only input Claude apps gateway uses to build its public origin, and the `X-Forwarded-Host` and `X-Forwarded-Proto` headers are ignored. Two steps follow from that. Set the OAuth client's authorized redirect URI to `<public_url>/oauth/callback` ahead of the first sign-in, and redeploy whenever `public_url` changes. `X-Forwarded-For` is handled separately: the gateway trusts it for client IPs only if `listen.trusted_proxies` is set.